Getting a Claude Enterprise MCP tunnel stack running with Helm takes two chained commands: one installs the verified chart with your `values.yaml`, and the other watches the deployment roll out. Whatever you call the release, `mcp-tunnel` stays part of the name. The pair is `helm install` followed by `kubectl rollout status`, with your verified version and digest filled in:

```bash
helm install mcp-tunnel \
  oci://us-docker.pkg.dev/anthropic-public-registry/charts/tunnel:<chart-version>@<chart-digest> \
  -n mcp-tunnel \
  -f values.yaml &&
  kubectl -n mcp-tunnel rollout status deployment/mcp-tunnel
```